Fewer searches and less scrolling through ads and attention-grabbing content were the benefits that Bryan McCann, CTO of You.com, said he got from one of his company's features. He described its results as high-quality and comprehensive in Anthropic's customer story on You.com. The feature relies on Claude to supply comprehensive, contextually relevant information, and its name is the Research Agent.